A construction software team has the first build of an estimating plugin ready and wants its pipeline to register it with no clicking in a browser.

The Plugins API for Claude Enterprise handles this with a key holding the `read:plugins` and `write:plugins` scopes. First, find a marketplace that accepts uploads:

```
GET /v1/organizations/plugin_marketplaces?owner_type=organization&source=manual
```

The `manual` filter matters because marketplaces synchronized from Git accept no uploads. Pass the chosen marketplace's ID as `marketplace_id` when creating the plugin from the build:

```
POST /v1/organizations/plugins
```

Omitting `marketplace_id` uses the library marketplace.

This first build becomes the served version, the one members get once the plugin is available to them. Its ID arrives in the response as `latest_version_id`. The pipeline should keep that ID, since it names the version the team wants served.